**How to draft Section 5.5, "Strategies for Recruitment and Retention," with the NIH/FDA protocol template**

The Clinical Trial Protocol skill in Anthropic's anthropics/healthcare GitHub repository includes a protocol template for Phase 2 and 3 trials funded by the National Institutes of Health (NIH) and conducted under a Food and Drug Administration (FDA) application. Section 5.5 of that template asks for the general strategies for recruiting participants and retaining them. The skill produces preliminary protocols only, and they do not constitute FDA or IRB approval.

1. **Decide where the detail goes.** Section 5.5 may point to a separate, detailed recruitment and retention plan in the manual of procedures (MOP). Plans for individual sites could go in a site-specific standard operating procedure (SOP). The items below can be placed in either Section 5.5 or the MOP.
2. **Give the numbers.** State the target sample size by gender, race and ethnicity, and age. Add how many people, including women and minorities, are expected to be screened to reach target enrollment. These figures should be consistent with Section 9.2, Sample Size Determination.
3. **Describe the pace and reach.** Give the anticipated accrual rate and the anticipated number of sites and participants from the U.S. and from outside the U.S.
4. **Say where participants come from.** Examples are an inpatient hospital setting, outpatient clinics, a student health service or the general public. List the recruitment venues and explain how potential participants will be identified and approached.
5. **List the types of recruitment strategy.** Patient advocacy groups, a national newspaper, local flyers and social media are examples. Specific names of places where advertisements may run are not needed.
6. **Plan for retention if participation is long-term.** Describe procedures such as multiple ways of contacting participants, visit reminders and incentives for attending visits.